**`budget_tokens` and the `"enabled"` thinking type**

`budget_tokens` is the required companion of `thinking: {"type": "enabled"}` in the Claude Messages API. Together they select extended thinking, a deprecated mode in which Claude thinks against a token budget. Five models accept it: Claude Mythos Preview, Claude Opus 4.5, Claude Haiku 4.5, and, marked as deprecated, Claude Opus 4.6 and Claude Sonnet 4.6. The other 15 models that support thinking return a 400 error, among them Claude Opus 4.7, Opus 4.8, Opus 5, Sonnet 5 and Haiku 5.5.